A beekeeping supplies shop has no IT administrator, so its developer was puzzled when the product description agent reported `Access restricted by network policy. Contact IT Administrator.` with status 403. The wording sent her to the environment's list of permitted hosts.

The failing request was a Claude API call made by code in a `limited` cloud sandbox on Claude Managed Agents (beta). The Claude API restricts certain calls from such sandboxes, and this message is what it returns for restricted 403 calls that have no vault-specific or memory-specific message.

Because the response originates in the Claude API, adding hostnames to `allowed_hosts` does not clear it. She should move the call out of the sandbox, and she should not turn on `unrestricted` networking, which lets anything in the sandbox leave it.